In the Claude SDKs, the `AnthropicBedrock` client reaches Claude through Amazon Bedrock's `bedrock-runtime`. It can work with either of two endpoint types, global or regional. The route has a limit to keep in mind: some features are not supported on it. The model IDs to use with `AnthropicBedrock`, the client in each language, and the list of unsupported features are given at `https://platform.claude.com/docs/en/build-with-claude/claude-on-amazon-bedrock-legacy.md`.